**Q: I assumed an MCP client always has to do a discovery round trip before its first call. Is that so?**

That round trip is not required. The Model Context Protocol (MCP) specification version 2026-07-28 makes `server/discover`, the method that reports a server's versions, capabilities and identity, optional for clients. A client can invoke any RPC inline, for example `tools/list`, as its first request. If the server does not support the protocol version that the client requested, the client handles `UnsupportedProtocolVersionError`.

One case calls for discovery anyway. On the stdio transport, a client that supports both modern servers (per-request `_meta`) and legacy servers (`initialize` handshake) **SHOULD** send `server/discover` first as a backward-compatibility probe.